**Could someone show a full, minimal example of logging each request and its status code with the Anthropic Python SDK?**

Use middleware, a function the SDK runs around each request it sends. This one prints the method and URL, forwards the request, prints the status code and returns the response:

```python
from typing import Any

from anthropic import Anthropic, APIRequest, APIResponse, CallNext


def logging_middleware(request: APIRequest, call_next: CallNext) -> APIResponse[Any]:
    print(f"-> {request.method} {request.url}")
    response = call_next(request)
    print(f"<- {response.status_code}")
    return response


client = Anthropic(middleware=[logging_middleware])
```

`APIRequest`, `APIResponse` and `CallNext` all come from the `anthropic` package, alongside `Anthropic`. The request object exposes `method` and `url`, and the response exposes `status_code`. Passing the function in the `middleware` list attaches it to that client.